Seasonal Planner for Etsy, a plugin in the Claude marketplace, includes five skills, each handling one part of seasonal work on Etsy listings. They are after-season-cleanup, schedule-season-change, season-keywords, season-tag-plan and seasonal-calendar. Each skill's description says what it does and when to use it, such as when a seller asks what season to prepare for or wants holiday tags to go live later.